**MCP connector data in a ZDR organization**

An organization on Legacy ZDR (legacy zero data retention) or the beta EFS ZDR (Enterprise Frontier Safeguards ZDR) might send `mcp_servers` in a `/v1/messages` request and see it accepted. The data that the MCP connector handles is then retained according to standard policy, outside the ZDR arrangement. This follows a general rule on the Claude API: an ineligible feature isn't reliably blocked, and its own documented retention policy governs its data, except where the eligibility table's Details column gives a different rule. Such features are rated "No".